**Scope and permanence of customer-managed encryption keys**

With customer-managed encryption keys (CMEK), an organization creates its own key in AWS KMS, grants Anthropic access to it through the key policy, and has Claude data protected under that key. Two properties shape any plan to adopt it: how much the key covers, and when the commitment becomes final.

Coverage depends on the product. Claude Platform works at the level of the workspace, so a key protects the workspace that it is attached to. Claude Enterprise works at the level of the organization. A single key applies to all of it, and there is no room for a second one.

The moment of commitment follows from that difference. Claude Platform splits setup into three actions. An Organization Admin adds the key to the **Encryption keys** list in the Claude Console, clicks **Verify** to check it, and then attaches it to a workspace. The attachment is the irreversible action, and a key that has only been added and verified is not yet protecting a workspace. On Claude Enterprise there is no separate attachment, so adding the key is itself the step that can't be undone.

Past that point the two products behave alike. The key can't be removed from the workspace or organization, and no other key can take its place. Deleting the key leaves the protected data beyond Anthropic's ability to recover.

For Claude Enterprise this rules out an experiment in the organization that people use every day. Adding the key is permanent there, and it also turns off or changes some features for every user. A trial of CMEK belongs in a separate organization.